**How many objects does Claude's context editing take in Java?**

*Experienced with the SDK, first time with context editing. Before I start guessing at builders: what nests inside what?*

Think of three layers, all on the beta endpoint `client.beta().messages()`. The outer one is the config on the request:

```java
.contextManagement(BetaContextManagementConfig.builder()...)
```

Next comes the edit strategy, which is `BetaClearToolUses20250919Edit` for tool uses or `BetaClearThinking20251015Edit` for thinking. The innermost layer is the trigger, a `BetaInputTokensTrigger`. Build the trigger as a separate object first and then pass it to the edit's builder. The Anthropic Java SDK gives the edit builder no `.inputTokensTrigger(N)` method that would take the number directly. For the exact setter names, run `javap` on the edit and trigger classes.